# Five mistaken assumptions about effort on Claude Fable 5.2

**"Effort only affects thinking."** On the Claude API, the effort level for Claude Fable 5.2 also shapes the number of tool calls, the duration of a turn, and total token use. It takes one of five values (`low`, `medium`, `high`, `xhigh`, `max`) and deserves tuning together with the prompt.

**"A level means the same thing on every model."** Only the ordering is shared across Claude models. How much thinking a level produces can differ, so a value tuned on Claude Fable 5.1 or Claude Opus 5.5 shouldn't be copied over. Repeat the comparison of levels on Claude Fable 5.2.

**"`low` is too weak for code."** Claude Fable 5.2 at `low` outperforms past models at that level on coding evaluations, and Anthropic's testing put its scores near those of Claude Fable 5.1 at higher effort. Quick exchanges, well-specified tasks, and high-volume workloads such as fast subagents all suit it.

**"`xhigh` is a safe upgrade for any coding agent."** Its improvement on Anthropic's internal coding evaluations was slight, and it spent many more tokens. Reserve it for the hardest long-running coding and agentic work, after you have measured a gain.

**"A prompt can switch thinking off for trivial messages."** From `high` upward, Claude Fable 5.2 thinks ahead of almost every reply, including one to a greeting. Anthropic tested an instruction to answer directly without deliberating, and the model still thought at `medium` and above. Lowering effort for those turns is the remedy when simple requests run slow or cost more.